No off switch, no token budget and no way to skip up-front thinking: if a Claude Messages API request gets a 400 error for each of `"disabled"`, `"enabled"` and `"between_tools"` as the `thinking` type, the model offers a single mode. That describes Claude Fable 5, Fable 5.1 and Fable 5.2, Claude Mythos 5, Mythos 5.1 and Mythos 5.2, Claude Opus 5.5 and Opus 5.6, and Claude Sonnet 5.6. Their one mode is adaptive thinking, where Claude judges how much to think. Leave `thinking` out or send this value:

```json
{"type": "adaptive"}
```